A release manager is drafting rules for how machine-written changes reach production and wants a working model to compare against. Anthropic's case study on etoro, the trading and investing company, lists its gates. Code merges through human review. Automated code review checks each pull request for gaps against the spec. Agent changes run through a gated lane, so nothing takes effect without approval. New agents pass the same gate: each one is code in etoro's repository, so the engineering team signs off through a pull request that must pass CI. Every production deploy also needs agents to test the release. One thing is looser. What an agent learns stays more fluid, because its memory changes as it works. etoro's agents are built on Claude Code.